**A sub-agent that loses its reasoning on resume**

An orchestrator persists its main conversation completely but treats system notes sent to a sub-agent as temporary. When the sub-agent's conversation continues, those notes are absent, and on a Claude API model with preserved thinking, such as Claude Fable 5.1, the `thinking` blocks produced after the first note no longer match the history. The fix is to store and replay each mid-conversation `role: "system"` message in every transcript, whether or not it was turn-scoped with `clear_at`.